Turning a `tool_search` request from Claude into discovered tools takes two steps in the Claude Cookbook embeddings recipe of November 24, 2025. The Python code first ranks tools by meaning with `results = search_tools(query, top_k=top_k)`. It then returns `[{"type": "tool_reference", "tool_name": result["tool"]["name"]} for result in results]`, a list of references that identify each match by name. Both steps live in the handler function `handle_tool_search(query, top_k=5)`.